Teams whose websites are built in code, rather than run through a content management system, are the group that one Claude marketplace plugin especially targets for search visibility work. That plugin is Rampify. It moves content marketing work into Claude for two kinds of search, Google search and AI search, and it supplies site audits, keyword research, insights from Google Search Console, and specs that are ready for fixing issues in the codebase.